**Can a read-only monitor see run history?**

*I've a little monitoring bot with the Claude Viewer role on Claude Models on Google Cloud (Anthropic managed). Will it be able to pull past deployment runs, or is that extra access?*

It will. Reading deployment runs needs the IAM permission `deployments.get`, which `roles/claude.viewer` includes. That permission authorizes three routes:

```
GET /v1/deployment_runs
GET /v1/deployment_runs/{deployment_run_id}
GET /v1/deployments/{deployment_id}
```

The first route is the surprising one: although it returns a list of runs, it checks `deployments.get` rather than `deployments.list`. The `list` permission covers `GET /v1/deployments`, the list of deployments themselves. `roles/claude.user` and `roles/claude.admin` include `deployments.get` too.